**Which finance tool covers which task**

Four financial tasks are covered by the sample tools in "Tool search with embeddings", a Python recipe in the Claude Cookbook. Looking up a share price needs a `ticker`, with the boolean `include_history` optional, and belongs to `get_stock_price`. Changing money between currencies needs `amount`, `from_currency` and `to_currency`, the inputs of `convert_currency`. Working out investment growth takes `principal`, `rate` and `years`, plus an optional `frequency`, and is the job of `calculate_compound_interest`. Fetching recent news on a company or sector takes a `query` and an optional `limit` on the number of articles, which describes `get_market_news`.